The `type` field in the response of the Claude API's beta Remove User endpoint (`DELETE /v1/organizations/users/{user_id}`) states the deleted object type. For Users its value never varies: it is always `"user_deleted"`. It arrives alongside the ID of the member who was removed from the organization.

```json
{
  "id": "user_01WxYzAbCdEfGhJkMnPqRsTu",
  "type": "user_deleted",
  "user_id": "user_01WxYzAbCdEfGhJkMnPqRsTu"
}
```